Zero is the right number of user profiles to have created when you raise one particular plan with your Anthropic account team. The plan is to run everything your application does under the same profile while offering Enterprise Frontier Safeguards (EFS). If you work on Claude Models on Google Cloud (Anthropic managed) or Claude Platform on AWS, leave profile creation alone until you have asked. The option is called one user profile for your whole application.